Showing the agent's replies in a terminal, and nothing else from a Claude Managed Agents event stream, involves two selections in PHP. The first picks out message events from all the event types, and the second picks out text blocks from a message's content. A `match` on the event type with an `'agent.message'` arm and a `default => null` arm makes the first, and an `array_walk` callback makes the second.

```php
$printText = static fn($block) => $block->type === 'text' ? print($block->text) : null;

match ($event->type) {
    'agent.message' => array_walk($event->content, $printText),
    default => null,
};
```